**`POST /api/datasources` in Grafana**

`POST /api/datasources` creates a Grafana datasource. Its body varies by `type`, and the grafana-api skill reference in Anthropic's claude-tag-plugins repository says to include `type`, `name`, `url`, `access`, `jsonData` and `secureJsonData`. The `access` field is either `proxy` or `direct`. A separate endpoint tests a datasource's connection:

```
GET /api/datasources/uid/{uid}/health
```